**Creating and starting a Claude Managed Agents session in one call**

An application that wants an agent session working as soon as it exists can do both things with a single request. In the Claude Managed Agents API, a beta accessed with the `managed-agents-2026-04-01` header, the create call itself can carry the session's first events. The parameter for this is `initial_events`, accepted by `sessions.create` and supported in the Anthropic Python SDK from version 0.118.0.